The beta header `managed-agents-2026-04-01` applies to the session event stream of Claude Managed Agents. That feature has beta status on four platforms: the Claude API, Amazon Bedrock, Claude Platform on AWS, and Claude Models on Google Cloud (Anthropic managed). In the Python SDK its methods, `stream`, `send` and `list`, sit under `client.beta.sessions.events`, as in `client.beta.sessions.events.list(session.id)`.